**Which OAuth app changes the compliance feed can label**

A change to an OAuth app is labeled by field in the Claude Compliance API results from `GET /v1/compliance/activities`. Labels for names, logos and addresses are `name`, `display_name`, `logo_uri`, `logo_image_sha256`, `homepage_uri` and `redirect_uris`. The two Apple iOS labels are `apple_ios_bundles` and `apple_ios_attestation_environment`. The others are `scopes`, `status`, `user_restrictions`, `verification_status`, `client_federation_rule_id` and `unspecified`. Those fourteen strings are the possible values of `type` in the `updates` array of `platform_oauth_app_updated`.